A regional sales manager spends much of her week talking with Claude and wants to make her quarterly slide decks in the same place, instead of switching to a separate presentation editor. She wonders whether anything connects Claude to a slide tool.

Zoho Show is one such option. It is a plugin listed in the Claude marketplace at claude.com/marketplace/plugins/zoho-show, and its listing sums up its purpose as "Create, edit and manage presentation decks." That covers what she needs: making new decks, changing existing ones and keeping them in order.

To set it up, she opens the Zoho Show listing and clicks the "Add to Claude" button, which opens in a new tab.